**Keeping CLI behavior when moving to the Claude Agent SDK**

A task moved from the Claude Code command line into the Claude Agent SDK starts from a different system prompt unless one is chosen explicitly. The CLI's `claude -p` runs on the Claude Code system prompt by default, while an SDK call with no prompt option falls back to a minimal one limited to tool calling. To make the SDK match the CLI, select the `claude_code` preset. In Python, the option passed to `ClaudeAgentOptions` looks like this:

```python
system_prompt={"type": "preset", "preset": "claude_code"}
```